A head of sales with no role in the engagement asks the company's lawyer to forward the lawsuit timeline, reasoning that it is only a list of dates. The lawyer needs to decide whether sending it is harmless.

The working chronology template in the chronology skill of Anthropic's claude-for-legal litigation-legal plugin carries a privilege-inheritance notice on this point. It says the chronology is derived from matter documents that may be attorney-client-privileged, work-product-protected, common-interest or joint-defense material, or a mix, and that it inherits their protection status. Distributing it beyond the privilege circle, whether to business stakeholders outside the engagement, opposing counsel or a regulator, can waive protection over both the chronology and the underlying documents.

The notice advises three things: store it with privileged matter material, mark it consistently with house privilege conventions, and make distribution decisions deliberately. Forwarding it to the sales head is one such decision.